Model access through custom roles in Claude Enterprise is additive. When a member belongs to multiple groups with different custom roles, they get every model that any of their roles grants. One condition applies: the model must be enabled org-wide, since a role can only grant models that the organization level has left enabled.